The `capabilities/contextual-embeddings` directory of Anthropic's claude-cookbooks repository holds the material for the guide on contextual embeddings, a retrieval-augmented generation (RAG) technique that adds relevant context to each chunk before embedding. Its README lists three items: `guide.ipynb`, the main tutorial notebook; `data/`, with data files for examples and testing; and `evaluation/`, with evaluation scripts that use Promptfoo. Instructions for evaluation are in `evaluation/README.md`.